A developer is writing a script that collects the reports after each automated claims screen. Every run lands in a differently named folder, and he needs a dependable way to learn from the assistant's reply where the files went.

The fraud-detection skill in Anthropic's anthropics/healthcare repository gives him a fixed marker. It tells Claude to end its response with the run-directory path on its own line, so that downstream graders and tools can locate the artifacts:

```
Run directory: <absolute $FRAUD_OUT_DIR>
```

`$FRAUD_OUT_DIR` is the directory created for that invocation, named with a minute stamp in the form `run-$(date +%Y%m%d-%H%M)` under the skill's `out/` folder. The path given is absolute. His script can read that last line and find `index.html`, `referrals.xlsx` and the provider packets in the directory that it names.